A $0 org-level spend limit on usage credits persists when a Claude Enterprise organization migrates from Standard and Premium seats to usage-based Claude Enterprise seats. Because the org-level limit then covers all consumption, a $0 value blocks all access, and users may be locked out immediately after migration. Admins should look at the org-level spend limit settings first if users lose access unexpectedly.